**Q: ChatGPT as an MCP client: skills? events?**

According to the community-maintained Model Context Protocol (MCP) Extension Support Matrix, ChatGPT has partial support for Skills over MCP (`io.modelcontextprotocol/skills`), the extension for discovering skills and reading their instructions and supporting files.

For the Events extension (`io.modelcontextprotocol/events`), which delivers upstream events to a subscribed client, ChatGPT is listed as webhook only. Of the three delivery modes, poll and push are not supported there. Most Events implementations in the matrix predate SEP-3415 reaching Final and track the draft specification. Both extensions are opt-in, so a client uses them only when the server also declares support in the `extensions` field of its capabilities.